**`BetaServiceAccountWorkspaceMember`**

`BetaServiceAccountWorkspaceMember` is the object returned by Add Workspace To Service Account, a beta organization method of the Claude API. It describes a service account's membership in a workspace. Its `type` is `"service_account_workspace_member"`, and its other fields are `created_by_actor_id`, `implicit`, `service_account_id` (a tagged `svac_...` ID), `workspace_id` (a tagged `wrkspc_...` ID) and `workspace_role`. A 200 response has this shape:

```json
{
  "created_by_actor_id": "created_by_actor_id",
  "implicit": true,
  "service_account_id": "service_account_id",
  "type": "service_account_workspace_member",
  "workspace_id": "workspace_id",
  "workspace_role": "workspace_admin"
}
```